A game studio uses a Claude-based player-support tool and keeps the data in its own Amazon S3 bucket. Its lead engineer notices that Anthropic's roles are admitted by wildcard name, and drafts an extra rule so that fewer of them can start a session that erases files.

The Enterprise Frontier Safeguards (EFS) customer-held bucket template already contains that rule. The trust policies of the transcripts and review roles each include a deny statement called `OnlyNamedRolesMayRemove`. It applies to removal sessions, which are marked by their source identity, the label naming a session's job. On the transcripts role, it denies `sts:AssumeRole` under this condition:

```yaml
Condition:
  ArnNotEquals:
    aws:PrincipalArn: ["arn:aws:iam::804820989669:role/anthropic-storage-broker-transcripts"]
  StringEquals:
    sts:SourceIdentity: anthropic-efs-transcripts-removal
```

Only `anthropic-storage-broker-transcripts` can therefore use `anthropic-efs-transcripts-removal`. On the review role, two named roles can use `anthropic-efs-review-removal`: `anthropic-review-broker-cases` and `anthropic-review-broker-aws`. Any other principal is denied a removal session.